Three graduate students share one Claude Code cloud environment for a data-collection project. Their lab manager, Dana, is about to paste the lab's key for a survey service into the environment's settings as a variable, and she wonders who would be able to look at it.

Environment variables still work in Claude Code cloud environments, but anyone who uses the environment can read its variables, so all three students could read the key. Anthropic offers a second option called network secrets, in which an API key or token is stored on the environment and kept out of the session's virtual machine (VM). If Dana is content for everyone using the environment to read a value, a variable does the job. To keep the survey key out of the VM, she stores it as a network secret instead.